**Porting guide: identifying workflow run threads across SDK languages**

Code that sorts the session threads of a Claude Managed Agents (beta) session asks three questions of each thread. The logic is the same in every SDK, but field names and empty values differ.

**Does it belong to a run?** A workflow run is the execution of a program that an agent wrote to run other agents. Its threads hold the run's ID in `workflow_run_id`, as do their `session.thread_created` events. For all other threads and their creation events the field is empty.

| Language | Run field | Empty value |
| --- | --- | --- |
| JSON | `workflow_run_id` | `null` |
| Python, Rust | `workflow_run_id` | `None` |
| Ruby | `workflow_run_id` | `nil` |
| Java | `workflowRunId` | `Optional.empty()` |
| Go | `WorkflowRunID` | `""` |

A Go port therefore compares against the empty string where Python tested for `None`.

**Which thread is it?** Key on `session_thread_id`, spelled `sessionThreadId` in Java, `sessionThreadID` in PHP, and `SessionThreadID` in C# and Go. Don't key on `agent_name`, which can repeat within one run.

**Which agent does it run?** Read `agent` (`Agent` in C# and Go). An agent that you listed under `predefined_agents` in the `workflows` setting of `multiagent` appears with its `id` and `version`, and so does a subagent that you listed. That list is `predefinedAgents` in Java and PHP and `PredefinedAgents` in C# and Go. An inline agent, one that the workflow defines, has `type` `inline` and lacks both fields, so any column that stores them must allow empty values. Its name, description and system prompt come from the workflow, and the server names it when the workflow doesn't.